`condition` is a matcher in the `match` block of a Workload Identity Federation rule on Claude Platform. It holds a Common Expression Language (CEL) expression, as a string, that must evaluate to `true`. The expression sees a single variable, `claims`, a map containing the full decoded JWT claim set, in which nested objects are accessible as nested maps. This example checks both `sub` and `ref`:

```text
claims.sub.startsWith("repo:acme-corp/") && claims.ref in ["refs/heads/main", "refs/heads/release"]
```